# Decision Guide: Free Win or Tradeoff on the Claude API?

When a change promises to lower Claude API spend, first decide which kind of change it is. A free win cuts the bill and leaves output quality intact. A tradeoff lever buys its saving with some of the model's accuracy.

| Proposed change | Kind | When to do it |
|---|---|---|
| Prompt caching | Free win | First |
| Input-token hygiene | Free win | Before tradeoffs |
| Loop hygiene | Free win | Before tradeoffs |
| Output-token hygiene | Free win | Before tradeoffs |
| Batch processing | Free win | Before tradeoffs |
| Budgets | Tradeoff | After free wins |
| Effort | Tradeoff | After free wins |
| Model choice | Tradeoff | After free wins |
| Multi-model architecture | Tradeoff | After free wins |

**If the change is a tradeoff,** ask whether its effect on quality has been measured. Without that number, the decision is not ready. With it, show the quality loss beside the saving and let the owner of the workload accept or decline. Such a lever should never slip in unannounced.

**If the change needs validation,** remember that testing is not free. A baseline run and every per-lever validation pass exercise the model and are charged like any other API traffic. State the expected cost and secure approval run by run, or agree on one measurement budget for all of them.

**If you are sizing the saving,** look up the multipliers first. The batch discount and the cache write rates are subject to change, so confirm them on Anthropic's current Pricing page before you compute a savings ceiling, the upper bound on what a lever could save.